**How do I keep cache diagnostics running across a whole conversation instead of one pair of requests?**

*I have a chat loop on the Claude API. Do I always point diagnostics at the very first response?*

No, point it at the most recent one. Cache diagnostics compares a request with an earlier request to show where the prompt prefix diverged, and in a multi-turn loop you carry the latest response `id` forward as `diagnostics.previous_message_id` on every turn.

The first iteration has nothing to compare against, so it sends `null` (`None` in Python), which opts the request in. Turn 2 sends the `id` returned by turn 1, turn 3 sends the `id` returned by turn 2, and so on. The API stores a fingerprint only for requests that include the `diagnostics` object, so keep it on every call.